Removing an end customer's eligibility mark ends their approval for Enterprise Frontier Safeguards (EFS), so there is a case where a platform halts zero data retention (ZDR) yet keeps the mark. It arises when the customer's `programs.efs.status` shows `active` but, after more than a few minutes, one feature is still `inactive`. That feature is `data_retention_exemption`.